**`GET /about` in Google Drive API v3**

`GET /about` returns the current user, the storage quota and the import and export formats that are supported. The google-drive-api skill's endpoint reference, in the google-drive plugin of anthropics/claude-tag-plugins, lists it under "About & identity". The `fields` parameter, which selects the response fields, can request all four pieces of information together:

```
GET /about?fields=user,storageQuota,exportFormats,importFormats
```